**Q: I assumed the baseline table from Anthropic's clinical-trial-protocol skill would carry p-values to prove the arms are balanced. It does, doesn't it?**

No. The clinical-trial-protocol skill in Anthropic's life-sciences repository rules them out in section 9.4.5, Baseline Descriptive Statistics, with the instruction "NO statistical testing between arms". Baseline comparisons between the intervention arm and the control arm are descriptive only, and no p-values are presented. The skill states its rationale as follows: "Randomization ensures balance; hypothesis testing at baseline is inappropriate". Table 1 therefore shows descriptive figures such as means, medians, counts and percentages, with no significance tests between the arms.